**`roles/claude.admin`: permissions no other predefined role carries**

`roles/claude.admin` (Claude Admin) is the broadest of the three predefined IAM roles for Claude Models on Google Cloud (Anthropic managed). Three permission groups belong to it alone: encryption keys (`externalKeys.*`), compliance (`complianceReviewCases.*`, `complianceReviewNotices.list` and `complianceReviewItems.get`) and usage reports (`usageAnalytics.list` and `costAnalytics.list`). `roles/claude.user` and `roles/claude.viewer` include none of these, and that exclusion extends to the read-only `get` and `list` permissions in each group.